A program manager sees an order of steps and a timeline in a trial forecast report. Before copying it into a development plan, he asks whether this is how the industry normally proceeds or just the report's own suggestion.

The style guide of Anthropic's Clinical Trial Forecast skill is meant to prevent that confusion. It says the report's own sequencing or timing must never read as if it were standard practice. How Claude signals this is left as a judgement call. The guide's examples are the phrases "we propose" and "we estimate", or framing the whole passage as a plan. The rule belongs to a wider requirement that readers can always tell a cited fact from an estimate, an assumption or the sponsor's plan. Those signals tell him the timeline is the report's idea.